To send a contract for e-signature with Anthropic's Legal Productivity Plugin, a user supplies the document as the argument to a slash command, following the hint below:

```
argument-hint: "<document or contract to send>"
```

Before anything goes out, the document should be confirmed as final, and the user should keep in mind that the command helps with legal workflows but is not a source of legal advice. The command in question is `/signature-request $ARGUMENTS`, from the anthropics/knowledge-work-plugins repository.